A technical writer named Tomás inherits a Claude Code plugin whose files are called things like `cr.md` and `tg.md`, and he cannot tell what any of them does without opening it. The plugin-structure skill in the plugin-dev plugin (GitHub repository anthropics/claude-plugins-official) addresses this in its `component-patterns.md` reference, which gives three naming recommendations for plugin components.

File names should consistently match the purpose of the component. Names should be descriptive, indicating what the component does. Abbreviations should be avoided in favor of full words, for clarity. The same reference shows agent files named this way:

```
agents/
├── code-reviewer.md
├── test-generator.md
└── documentation-writer.md
```

Following that advice, Tomás renames `cr.md` to `code-reviewer.md` and `tg.md` to `test-generator.md`.